Sun Security uses the Claude Compliance API, Anthropic's API for bringing Claude activity into security platforms, to discover and inventory what is in use across Claude, Claude Code, and Cowork. The inventory covers agents, MCP servers, skills, and plugins. Sun Security enriches that activity with endpoint, SaaS, cloud, and identity context in order to surface sensitive-data exposure and risky agent behavior. Session content from Cowork and Claude Code is part of the Compliance API data for Claude Enterprise.